**Q: As far as I know, Claude Code's Read tool can never take in a big file at once and always stops at its size limits. Is that still how it works?**

That is out of date for text files. On October 9, 2026, Claude Code 2.1.296 gave the Read tool an `allow_large` option, with which Claude can read a text file beyond the usual size limits in a single call.

Two conditions come with it: Claude needs the whole file, and the context has room to hold it. The option belongs to the Read tool that Claude calls, and the usual limits are still the norm that `allow_large` goes past when those conditions are met.